**Q: Is it fine to paste my OIDC client secret and Postgres URL straight into gateway.yaml? It's just a config file.**

Don't do that. Secrets like `client_secret`, `jwt_secret` and `postgres_url` should not be written directly in the Claude apps gateway's `gateway.yaml`. Put a reference in the field instead, and the gateway resolves it when it boots. There are two forms: `${VAR}` reads an environment variable, and `${file:/path}` reads a file at an absolute path.

```yaml
oidc:
  client_secret: ${OIDC_CLIENT_SECRET}
store:
  password: ${file:/run/secrets/db-password}
```

Boot fails if the variable named in `${VAR}` is undefined, and a `${file:/path}` reference has to be the field's whole value.